To get from nothing to a live conversation with an agent in the web console of a self-hosted Claude Managed Agents server, you pass through two pages. The agent's page opens after you select **Agents**, click **Create agent**, choose a starting point like **Blank agent**, name the agent, and confirm with **Create agent**. The session's page, which has a message box at the bottom and updates while the agent works, opens once you click **Start session**, pick an environment, and finish with **Create session**.